**Our services are in several languages. What's the Claude SDK call in each for fetching a user profile after an enforcement webhook event?**

Pass the event's `data.id`, which is the profile's ID, to `GET /v1/user_profiles/{id}`. The equivalents are:

| Language | Call |
| --- | --- |
| Python, Ruby | `client.user_profiles.retrieve()` |
| TypeScript | `client.userProfiles.retrieve()` |
| Go | `client.UserProfiles.Get()` |
| Java | `client.userProfiles().retrieve()` |
| C# | `client.UserProfiles.Retrieve()` |
| PHP | `$client->userProfiles->retrieve()` |
| Rust | `client.user_profiles().retrieve()` |
| CLI | `ant user-profiles retrieve` |

Go is the odd one out, with `Get` where the others have retrieve. This call is how you see what changed, because user profile events hold only IDs. Organization webhooks are in beta on the Claude API, and delivery of user profile events isn't live.